For less flicker and flat memory use during long Claude Code conversations, there is fullscreen rendering, which has research preview status. A user can switch to it by running `/tui fullscreen`, or turn it on through the environment by giving `CLAUDE_CODE_NO_FLICKER` the value `1`. Where the variable and the `tui` setting disagree, the variable wins.

```json
{
  "env": {
    "CLAUDE_CODE_NO_FLICKER": "1"
  }
}
```